## Schema keywords that can block Claude's calls or file transfers

Tool calls that might not reach an MCP server, and file transfers that stop, can both trace back to where a keyword sits in the schema. For a connector tool that takes files from Claude through the experimental `io.modelcontextprotocol/files` extension, a root-level `allOf`, `anyOf`, `oneOf`, or `x-mcp-file` risks the first problem. A keyword such as `patternProperties` at that level risks the second. An `anyOf` is fine lower down, where it joins the file object with `{"type": "null"}` to make a file optional. The place to keep clear is the root of the tool's `inputSchema`.